**Q: I'm new to this. I ran the anthropics/healthcare protocol skill through the intervention details step and it reported completion. Is my trial protocol finished now?**

Not yet. In the clinical-trial-protocol skill from Anthropic's anthropics/healthcare repository, Step 3 (Intervention Details) writes only Sections 6-7, which cover the study intervention and discontinuation or withdrawal. Step 4 completes the protocol by adding assessments, statistics and operational content. In the skill's example metadata after Step 3, the two steps appear like this:

```json
"step_3_status": "completed",
"step_4_status": "pending",
```

Even once Step 4 has run, the result is a preliminary protocol. The skill's README says that generated protocols do not substitute for professional biostatistician review, FDA Pre-Submission meetings or legal review.